The authentication-flows guide is a concept file in the rest-api skill of the partner-built Zoom plugin, which lives in Anthropic's knowledge-work-plugins GitHub repository. It states that all Zoom REST API requests require OAuth 2.0 authentication, and it covers the supported OAuth flows and when to use each one. For full code examples, token storage and production patterns, the guide sends readers to a separate skill named zoom-oauth.